If creating a Claude Managed Agents (beta) session with an outcome definition returns status 400, one thing to check is whether that event is complete. Defining an outcome at creation means putting a `user.define_outcome` event into the `initial_events` list, where it faces the same acceptance conditions as it would on an existing session. One omission that gets the create request rejected is a missing `rubric`, which the event has to include.